`select(.type == "text")` is the `jq` step that keeps only the text blocks of a Claude Messages API response. It is needed because the response's `content` field is an array of blocks, each with its own `type`. Placing `.content[]` before it iterates over the array, and `.text` after it prints the text of every block that passed. With the cURL output stored in `$response`:

```bash
echo "$response" | jq -r '.content[] | select(.type == "text") | .text'
```